**Can I view or set a plugin's options from the shell?**

*I write setup scripts for our Claude Code installs, and I assumed plugin options needed an interactive session. Is there a command for this?*

There is: `claude plugin configure <plugin>`, which requires Claude Code v2.1.285 or later. It works with `userConfig` options, the options a plugin declares in its manifest, and it does two jobs. It can show an installed plugin's options and which of them are set, or it can save values that you pipe in on stdin using the `--values-stdin` flag.

```bash
claude plugin configure formatter@my-marketplace
```

Pass the full `name@marketplace` id as `claude plugin list` shows it, since this command doesn't accept a bare name.